`langfuse/experiment-action` is the GitHub Action that the Langfuse plugin for Claude Code uses for CI/CD gating. It runs automated quality checks on pull requests. The plugin, which integrates Claude Code with the open-source LLM engineering platform Langfuse, has a skill for configuring CI/CD experiment gates for automated regression checks. A user can request one by asking Claude, "Add a Langfuse experiment gate to my CI pipeline".